Triggering an automation for a particular contact in Resend is done by sending an event. An AI agent can send those events, and it can create, update and remove the event definitions. It can also look over an automation's runs and create, list, get, update or remove the automations themselves. These capabilities come with the Resend connector, an MCP server listed in the Claude marketplace.